A marketing coordinator is assembling attendees for a customer dinner. Her team already has a saved filter of promising accounts, and she wants to run it, then gather the chosen names into a fresh group she can edit as replies come in.

item, a listing in the Claude marketplace for CRM (customer relationship management) data, gives Claude tools for both steps. For saved views, it has `list_views` and `execute_view`. For lists, it has `list_lists`, `get_list`, `create_list`, `add_to_list`, and `remove_from_list`. Going by the names, her workflow maps to `execute_view` for the saved filter, `create_list` for the dinner group, and `add_to_list` or `remove_from_list` as the guest list changes. Saved views and lists are both among the data types item says it connects as live context.